**Q: What format does MCP's `requestState` need? Does it have to be base64 or a JWT?**

No particular format is required. MCP proposal SEP-2322 (Multi Round-Trip Requests, created 2026-02-03) defines `requestState` as an opaque string that means something only to the server. The server attaches it to an incomplete response, and the client sends it back on retry. Plain JSON, base64-encoded JSON, an encrypted JWT and serialized binary are all examples of acceptable encodings, and you may choose another. One obligation holds regardless of the encoding: whenever a request arrives containing `requestState`, the server MUST validate it. Because the SEP reflects the design at finalization, look to the current MCP specification for requirements added or changed since.